For a mirrored self-view, meaning the picture a participant sees of their own camera, a Zoom Video SDK for Web app needs one call on the media stream. The same call with the opposite argument removes the effect. The Zoom plugin in anthropics/knowledge-work-plugins shows it as `stream.mirrorVideo(true)` to enable and `stream.mirrorVideo(false)` to disable, with the stream taken from `client.getMediaStream()`.

```javascript
const stream = client.getMediaStream();
await stream.mirrorVideo(true);
// to undo it
await stream.mirrorVideo(false);
```